Running the full test suite takes several minutes, and a coding assistant built on the Claude Messages API sits idle until it finishes. Its developer wants Claude to carry on with other work in the meantime.

Async tools, launched on the Messages API on December 9, 2026, cover this case. The application answers the slow tool call right away with a `tool_result` block whose `status` is `"running"`. Claude keeps working, and the application sends the actual test results when they're ready. A wait tool declared in `tools` gives Claude something to call when it has nothing else to do or say until a result arrives.

Support depends on the platform and the model. On the Claude API, the developer can check a model in code by reading its `capabilities.async_tools.supported` value from the Models API.